**Which condition keys tie `sts:GetWebIdentityToken` to the Claude Platform on AWS gateway, so the grant only works for that caller?**

Use two conditions together. `aws:CalledViaLast`, checked with `StringEquals`, requires the gateway to be the one making the call. `sts:IdentityTokenAudience`, checked with `ForAnyValue:StringEquals`, requires the token to name one of Anthropic's two audiences.

```json
{
  "Effect": "Allow",
  "Action": "sts:GetWebIdentityToken",
  "Resource": "*",
  "Condition": {
    "ForAnyValue:StringEquals": {
      "sts:IdentityTokenAudience": [
        "https://api.anthropic.com",
        "https://platform.claude.com"
      ]
    },
    "StringEquals": {
      "aws:CalledViaLast": "aws-external-anthropic.amazonaws.com"
    }
  }
}
```

The AWS managed policies `AnthropicFullAccess`, `AnthropicLimitedAccess` and `AnthropicReadOnlyAccess` limit the action in the same way. The principal still needs `sts:TagGetWebIdentityToken` as well.